**Q: If `/claude-api latency-optimize` bundled three choices under one numbered bullet, would that still count as a single question to me?**

It wouldn't. The count is per thing you have to decide, regardless of how the items are numbered, so three choices in one bullet are three decisions. Setting aside the multiple-choice restriction questions, the first reply may carry one decision or none.

Two more limits apply. The decision can concern only what your request and your repository leave open, so anything you already said or the code already shows isn't asked. It also sits at the end of the reply, after the findings about your Claude API calls. Reading, fetching and profiling go ahead on a stated default in the meantime, while a spend always defaults to "nothing billed".